**Q: I'm curious about the app that gets generated in Anthropic's re:Invent 2025 coding agent demo. Where are its shared types defined, and what libraries does the UI use?**

In Canopy, the app built by the agent in anthropics/riv2025-long-horizon-coding-agent-demo, the shared types are Zod schemas kept in the `shared/` package. The repository's ONBOARDING.md marks that package as the source of truth. Code is bundled with esbuild, by way of the CDK `NodejsFunction`.

For the interface, Canopy draws its components from shadcn/ui, Radix UI and lucide-react. Drag and drop is handled by @dnd-kit, and charts are drawn with Recharts. The repository that defines this stack is archived and no longer maintained.